**Q: Who is Medallion? I saw the name come up in something about Claude in Slack.**

Medallion is a company that automates provider credentialing, licensing, and payer enrollment for healthcare organizations. It is one of three healthcare companies profiled in Anthropic's article "How healthcare organizations use Claude Tag," dated September 14, 2026. The other two are Insight Health and Tennr. Claude Tag is the beta product that brings Claude into Slack as a teammate. Each company is covered for a different use: Insight Health for incident response on production alerts, Tennr for maintaining internal tooling, and Medallion for building up payer expertise by having Claude Tag answer engineers' questions about payer rules.